**No sidecar allowed in our deployment. What does the Anthropic Python client setup look like when py-spiffe fetches the identity token?**

Wrap the fetch in a function and hand it to `WorkloadIdentityCredentials`:

```python
import os
import anthropic
from anthropic import WorkloadIdentityCredentials
from spiffe import JwtSource

AUDIENCE = "https://api.anthropic.com"
jwt_source = JwtSource()


def fetch_jwt_svid() -> str:
    return jwt_source.fetch_svid(audience={AUDIENCE}).token


client = anthropic.Anthropic(
    credentials=WorkloadIdentityCredentials(
        identity_token_provider=fetch_jwt_svid,
        federation_rule_id=os.environ["ANTHROPIC_FEDERATION_RULE_ID"],
        organization_id=os.environ["ANTHROPIC_ORGANIZATION_ID"],
        service_account_id=os.environ["ANTHROPIC_SERVICE_ACCOUNT_ID"],
        workspace_id=os.environ.get("ANTHROPIC_WORKSPACE_ID"),
    ),
)
```

`JwtSource()` connects to the SPIRE Agent socket at `SPIFFE_ENDPOINT_SOCKET`. The `audience` argument is a set of strings, and `.token` gives the JWT-SVID, SPIRE's signed identity token. Pass the function itself as `identity_token_provider`, without calling it. The Anthropic Python SDK invokes it before each token exchange for Claude API access, so the SVID it presents is unexpired.